**Two old config decisions in a board-game rules translator**

A publisher localizes board-game rulebooks with Claude Sonnet 5.5. Short card texts go out with thinking turned off, and full rulebooks go out with no effort level set. The developer now wants to move to Claude Sonnet 5.6 (`claude-sonnet-5-6`), released on December 21, 2026.

Both decisions are affected. On Claude Sonnet 5.6, thinking is always on, so the card-text code that turns it off can break and has to be changed.

The rulebook path has been relying on a default. Effort is a setting with levels such as `medium` and `high`. Claude Sonnet 5.5 defaults to `high`, while Claude Sonnet 5.6 defaults to `medium`. The developer should run sample rulebooks at several effort levels on the new model, compare the translations, and set the chosen level explicitly.